**Can I reuse what I know about VM managed identity claims when writing a federation rule for an AKS pod?**

Yes, the claim shape is identical, provided you inspect the right token. On the Entra-mediated path for Azure Kubernetes Service (AKS), Anthropic's rule evaluates the Microsoft Entra token returned by the `client_credentials` exchange, not the file Kubernetes projects. Fetch that Entra token from inside a labeled pod and decode it:

```json
{
  "iss": "https://login.microsoftonline.com/<TENANT_ID>/v2.0",
  "sub": "9f8e7d6c-1a2b-3c4d-5e6f-...",
  "aud": "<APP_ID>",
  "oid": "9f8e7d6c-1a2b-3c4d-5e6f-...",
  "tid": "<TENANT_ID>",
  "azp": "<IDENTITY_CLIENT_ID>",
  "ver": "2.0",
  "exp": 1775527120
}
```

Both `sub` and `oid` hold the managed identity's object ID. `aud` is the client ID of the app registration representing the Claude API audience, and `azp` is the identity's client ID, the same value as `AZURE_CLIENT_ID`.